**Q: Two things I need from the Compliance API: whether a shared session was ever opened, and when an admin changed how a plugin gets installed. Possible?**

Both are available from `GET /v1/compliance/activities`. Session shares have three types: `session_share_created` when the share is made, `session_share_accessed` when it is accessed, and `session_share_revoked` when it is withdrawn. The middle one answers your first question. For plugins, `plugin_installation_preference_updated` records an org admin changing a plugin's installation preference. One request can ask for both:

```
GET /v1/compliance/activities?activity_types[]=session_share_accessed&activity_types[]=plugin_installation_preference_updated
```